**Taking the person out of the middle**

Every morning Tomás, a support lead at a bike-parts shop, sits between Claude and the order system. Claude asks for an order's status, he checks it, types the answer back and waits for the next question. He wants to hand over a task and return to a finished result.

He is describing an agent. On the Claude API, an agent is an autonomous version of Claude that runs both sides of the messaging loop with no human in the middle. It receives a task, picks a tool and executes code in a loop until Claude decides the task is done. Put briefly, it is Claude in a loop: observe, decide, act, repeat.

For Tomás, a developer defines the order lookup as a tool and writes code that runs it whenever Claude asks. The turns still alternate, but the tool's result takes the place of his typed reply.